An issue mention in one of Claude's replies can have the right shape, `owner/repo#123`, and still not be clickable in Claude Code. One cause is where the mention sits. Text that Claude formatted as code, whether inline or as a whole block, is left unlinked. The rule for issue reference links is that everything within a code span or code block remains ordinary text.